**Worked example: what happens when an MCP resource is attached**

A company's MCP server offers a workshop agenda as a resource, a piece of data that people attach to messages. The developers gave it the address, or URI, `agenda://spring-workshop`. Each resource must have an address, and since the server's author chooses it, the booking system that stores the agenda need not contain anything by that name. They also passed `mime_type="text/markdown"` to the MCP Python SDK's `@mcp.resource()`.

A person attaches the agenda in Claude Code. Claude Code asks the MCP server for the resource at `agenda://spring-workshop`. The server runs the resource's function, which requests the agenda from the booking system, and then sends this back:

```json
{
  "uri": "agenda://spring-workshop",
  "mimeType": "text/markdown",
  "text": "# Spring workshop, March 12\n\n- 9:00-10:00 Opening talk\n- 10:30-12:00 Design talk\n- 13:00-14:30 Planning talk\n"
}
```

The `uri` field repeats the address. The `mimeType` field carries the MIME type, a standard label for a format, and `text/markdown` tells Claude Code that the content is Markdown. The `text` field holds the agenda, in which the design talk starts at 10:30.

Later, the planners edit the agenda in the booking system and move the design talk from 10:30 to 11:00. A colleague then attaches the same resource. What time does Claude see?

Claude sees 11:00. The function runs afresh on every attachment, and it reads from the booking system, where the planners made their change. Fetching from the system that keeps the data is what gives each person the latest version at the moment they attach it.